Step 1 of business-pulse, a skill in Anthropic's small-business plugin, is about pulling data in parallel. It tells Claude to dispatch all connector calls in a single parallel batch and points to `reference/data_sources.md` for the exact mapping of tools to metrics. Serial pulls are ruled out, and the skill gives its reason: latency turns a 30-second skill into a painful wait.